**The four directives on a hand-written eval page**

`default-src 'none'`, `script-src 'unsafe-inline'`, `style-src 'unsafe-inline'` and `img-src data:` make up the content policy for any page written by hand beside `report.html` in the `claude-api` skill's eval and hillclimb tooling. They go in a meta tag:

```html
<meta http-equiv="Content-Security-Policy" content="default-src 'none'; script-src 'unsafe-inline'; style-src 'unsafe-inline'; img-src data:">
```

The page must also reference no CDN scripts, fonts or images. With both measures in place, it opens from `file://` and the eval data it shows stays on the machine.